To start a batch transcription job in Zoom Scribe, a client sends a JSON body with four top-level objects: `input`, `output`, `config` and `notifications`. The request declares that body with the header `Content-Type: application/json` and authenticates with `Authorization: Bearer $TOKEN`. In the curl example from the scribe skill of the partner-built Zoom plugin for Claude, the endpoint that receives this POST is the Scribe jobs URL:

```text
POST https://api.zoom.us/v2/aiservices/scribe/jobs
Authorization: Bearer $TOKEN
Content-Type: application/json
```